Headroom is usually what people are asking about when traffic spikes at a boundary. For that reason Claude adds a labelled line for the quota or capacity limit, on the condition that such a limit exists, and the spike window is marked on the chart as well. Both markings are required by the ingress/egress graph spec in `references/charts.md` of claude-tag-oncall, the oncall plugin for @Claude Tag.